**My plan is to add the `wait` tool only once a slow job actually starts. Is that the right time to declare it in the Claude Messages API?**

Declare it earlier. The wait tool, which the model calls when it has nothing to do until a running tool call has a result, should be in `tools` from the first request of the conversation, so that `tools` does not change midway.

```json
{"type": "wait_20261101", "name": "wait"}
```

At a certain point the declaration becomes mandatory. Once `messages` holds a `tool_result` whose `status` is `running`, or a later result for that same call, the request must declare `wait_20261101`. Including the tool from the start satisfies that requirement without editing your tool list in the middle of a conversation.